**Q: I assumed parallel agents editing one repo would trample each other, so big migrations have to go file by file. Is that still true in Claude Code?**

No. A dynamic workflow, the JavaScript orchestration script that Claude writes from your prompt, can migrate many files in parallel. It first discovers which files need migrating, then transforms each one in an isolated copy so the edits don't conflict, and finally verifies each result. Put the isolation in your request:

```text
use a workflow to migrate every component under src/components/ from JavaScript to TypeScript, working on each file in its own isolated copy
```

Dynamic workflows come with all paid plans and Anthropic API access, and run on Amazon Bedrock, Google Cloud's Agent Platform, and Microsoft Foundry. Pro requires enabling them in `/config`.